**9 MiB MCP response on self-hosted Claude Managed Agents: does the model get the first 8 MiB or nothing?**

None of the result. A self-hosted Claude Managed Agents server refuses a response over 8 MiB from a Model Context Protocol (MCP) server, and the model reads an error in place of the tool's output. The server doesn't trim the extra 1 MiB and pass along the rest.

Shortening is a separate behavior that applies to results the server accepts. Those are stored up to 8 MiB, and a long one might be read by the model only in part. Your 9 MiB response never reaches that stage, because it is rejected.